**Only workspaces with EFS switched on can store copies of our requests, correct?**

The condition is broader than that. Once an organization gets access to Enterprise Frontier Safeguards (EFS), in beta on Claude Models on Google Cloud (Anthropic managed), workspaces configured to retain data may keep copies of API requests and responses. This applies whether the data sits in Anthropic-managed storage or in your own bucket.

Reconfiguring workspace or organization settings later won't remove copies already kept.

Your team can read a copy in just two cases: you connect **Safety Case and Transcript storage**, or Anthropic flags the copy for your review. Check which workspaces retain data before accepting the EFS terms.